Tired of risk summaries that could describe any company, a portfolio manager wants to learn what changed for one business since last year. The Research Desk, Anthropic's workshop sample code in the GitHub repository anthropics/cwc-workshops, grades its filing analyst agents on that point. Each analyst reads SEC filings for one ticker and delivers a JSON scorecard, and the filing-analysis rubric includes a criterion called "Risk work is comparative".

Two scorecard fields are checked. The `top_risks` field must reflect Item 1A of the filing being analyzed. The `risk_factor_changes` field must describe genuine differences versus the prior year's filing, and generic boilerplate does not satisfy it.

When two years of filings look alike, the analyst has an accepted answer: `risk_factor_changes` may state that nothing material changed. The manager should get either real year-over-year differences or a plain statement that there were no material ones.